**Troubleshooting: finding the Tax or VAT ID field for Claude Pro, Max, or Ultra**

*I'm signing up and there is nowhere to enter my VAT ID.*
Fill in your address first. The Tax or VAT (value-added tax) ID field is not displayed until the address information has been entered, and even then it appears only when that address is eligible for tax purposes. If the address is complete and no field shows, the address may not be eligible. The field is optional when it does appear.

*I entered my ID during signup. What should happen next?*
The order is address, then ID: once the optional field appears, type your Tax or VAT ID into it. A correctly entered ID lets you proceed with the signup, so if you cannot continue, check what you typed.

*I already subscribed and can't locate the field in my settings.*
After signup, the ID lives inside the payment update form. Go to Settings > Billing in your Claude account and click "Update" next to your payment method. The form that opens should include a field for entering or changing the Tax or VAT ID.

*Which tax jurisdiction does my subscription fall under?*
That is decided by the billing address on your paid Claude account. If you have a question about the jurisdiction, the billing address is the detail to review.